**Q: Bedrock has `anthropic[bedrock]`. Which bracketed extra do I add to use Claude on Microsoft Foundry from Python? I can't find one.**

You don't need one. Support for Microsoft Foundry ships in the base package of the Anthropic Python SDK, so the plain install covers it:

```bash
pip install anthropic
```

This sets Foundry apart from the SDK's other cloud integrations. Amazon Bedrock, Claude Platform on AWS, and both Claude Models on Google Cloud offerings (Anthropic managed and Google managed) are each installed with a pip extra. For Microsoft Foundry, listing `anthropic` alone in your dependencies is enough.